**Detecting misuse that spans many requests**

An attacker who submits hundreds of slightly different versions of one prompt, hoping that one succeeds, is using Best-of-N jailbreaking, a pattern that shows up across the requests taken together. Data extortion campaigns and state-sponsored espionage likewise emerge only from a view over many requests. Finding such threats requires holding prompts and outputs temporarily so that they can be examined as a group rather than one at a time. That need is why Anthropic has a 30-day retention policy for covered models, meaning Mythos-class models and similarly capable future models that it designates.